**First time using Anthropic's Rust SDK. Is plain `cargo add anthropic` all the setup I need before managing our organization's members?**

Add the crate with its `admin` feature:

```bash
cargo add anthropic --features admin
```

That feature is the Rust prerequisite for the Admin API, the part of Claude Platform that manages an organization's members, invites, workspaces and API keys. Once it's enabled, you reach resources through a chain of method calls rather than fields, and you build parameters with `new()` followed by setters. Listing members looks like this:

```rust
client.beta().organization().users().list(UserListParams::new().limit(10))
```

What you do with that call decides how much you get back. Applying `.await` returns one page of members, while `.auto_pager()` moves through all the pages for you.